`com.anthropic:anthropic-java` and `com.anthropic:anthropic-java-foundry` are declared together in a Java build that targets Claude in Microsoft Foundry. Anthropic's Gradle and Maven examples pin both at version 3.27.0. The Gradle form looks like this:

```kotlin
implementation("com.anthropic:anthropic-java:3.27.0")
implementation("com.anthropic:anthropic-java-foundry:3.27.0")
```

Microsoft Entra ID authentication adds a third dependency, the Azure Identity library `com.azure:azure-identity`. Use the latest version of it listed on Maven Central.